Claude Code 2.1.308 is the minimum earlier version of the Claude CLI binary (the agent helper) on which conversations and tasks run after a failed download, in Claude Desktop 19.28495.1 or later on third-party (3P). A successful download in Claude Desktop 3.1623.4 or later puts a version that meets this minimum on the device. If the device has only an older version, conversations and tasks fail to start as they do with none.